Replacing made-up inputs with real ones is an optional step in building a personal Claude benchmark, taught in the Claude Academy course "AI Fluency for Scientists" (beta). Real material makes the results mean more, and you can replace one input or all five. In the chat where Claude drafted the items, send:

```
Replace the input for item [the item number] with this real one, and update what a passing answer looks like:

[your real input, pasted as text]
```

Use only what your data-sharing rules allow, because the material will be saved in the skill that stores the benchmark.